**My own settings have a gateway address with custom model ids and a small auto-compact window next to it. Claude Desktop's Code tab, running on Anthropic's API, seems to skip them. Why would that be?**

Claude Code 2.1.332 changed Claude Desktop's Code tab, when it is on Anthropic's API, to ignore two kinds of values found in your own settings beside a gateway address. The first kind is model ids that don't start with `claude`, which covers default, side-request, alias and subagent model ids. The second is a `CLAUDE_CODE_AUTO_COMPACT_WINDOW` value under 200K. For the window, the changelog says to use the `/autocompact` command instead.